After every social post has been staged in HubSpot, the user gets a table listing each post's date, channel, first 60 caption characters and status, plus a direct link to the campaign in this form:

```
https://app.hubspot.com/content/{portalId}/social/campaigns/{campaign_id}
```

Claude fills that table from `GET /marketing/v3/social/posts?status=SCHEDULED&campaignId=<campaign_id>`, which filters to scheduled posts in the campaign. This verification step is prescribed by the canva-creator skill's HubSpot staging reference in Anthropic's small-business plugin.